Model support for on-demand compaction, the Claude Platform beta (header `compact-2026-09-04`) that summarizes a conversation at the application's request, covers these model IDs:

- `claude-fable-5-2`, `claude-fable-5-1`, `claude-fable-5`
- `claude-mythos-5-2`, `claude-mythos-5-1`, `claude-mythos-5`, `claude-mythos-preview`
- `claude-opus-5-6`, `claude-opus-5-5`, `claude-opus-5`, `claude-opus-4-8`, `claude-opus-4-7`, `claude-opus-4-6`
- `claude-sonnet-5-6`, `claude-sonnet-5-5`, `claude-sonnet-5`, `claude-sonnet-4-6`
- `claude-haiku-5-5`

A compaction request has to name a model that supports the feature.